To restrict agents to a single port on a shared host, write the port into the allowlist entry, as in `mcp.example.com:443`. This matters in self-hosted Claude Managed Agents whenever a Model Context Protocol (MCP) host runs other services, because a bare hostname lets whoever can save an agent aim it at any port there. The port goes only in `mcp.allowed_hostnames`. If the same host is also marked as private in the settings file, its line in `mcp.private_hostnames` holds the hostname alone.